Study Duration, as defined in the NIH/FDA clinical trial protocol template used by Anthropic's clinical-trial-protocol skill, is the estimated time in months from when the study opens to enrollment until completion of data analyses. It differs from Participant Duration, the field after it in the Synopsis table, which is the time (for example, in months) each individual participant takes to complete all participant visits.